To write code for an integration like Signal, engineers at RAINN, the Rape, Abuse & Incest National Network, can start from a clear spec, spin up what CTO William Bondurant calls a "council of agents," and review all the output before release. The tool they use for this is Claude Code. Because RAINN is, in Bondurant's words, "an AWS shop," the team reaches it through Amazon Bedrock.